**`mods/tsconfig.json` and shared noun contracts**

`mods/tsconfig.json` in the anthropics/claude-code repository includes this pattern:

```
*/types/**/*.d.ts
```

The pattern brings in the mods' noun contracts, the `types/index.d.ts` files that declare nouns a mod adds to `$`. Mods are Claude Code plugins whose behaviour lives in a hooks module. As a result, `$.telemetry.log(…)` in the `diff` mod is typed against the `telemetry` mod's contract as it stands. A calling mod reads that same file and never copies it. If a helper must name one of the contract's types, it imports the type from that folder by path.